**Q: I'm new to all this. I want to set up a box where customers pick their own items, plus maybe sell gift cards. Can the Subbly plugin for Claude set those up in my store?**

Both fall under `subbly-catalog`, the component of the Subbly Ecommerce Toolkit plugin that creates and changes what a Subbly store sells. A box where customers choose the contents is a build-your-own bundle, and the component handles both fixed and build-your-own bundles, with subscription boxes and kits given as examples. Gift cards are on its list too, along with one-time products, subscription products, variants, plans and prices. The plugin is listed in the Claude marketplace and connects an AI assistant to Subbly.